Does hosting Claude Tag on a self-hosted runner pool change where a reviewer finds its sessions? It does not. In the Compliance API for Claude Enterprise organizations, a Claude Tag session started in Slack comes from the same place whether it ran on such a pool or in an Anthropic-managed cloud environment. Cowork sessions begun on claude.ai web or mobile, which run in the cloud, come from there too. That place is the remote session endpoint family, `/v1/compliance/apps/sessions/remote`. Some product coverage is in beta.